As a capability floor, Claude Sonnet 4.6 applies to advisors no matter which executor is running. In the Claude API's beta advisor tool, the executor performs the task and the advisor is the model it consults for a plan or course correction. In general, that advisor has to be at least as capable as Claude Sonnet 4.6 and at least as capable as the executor too. This is a general rule only. The exact valid pairs come from each executor's list of supported advisors, so start the choice there.